**Confirming that a usable summary arrived**

Before an application discards old messages after a paused threshold compaction (the Claude API's beta `compact_20260112` edit with `pause_after_compaction`), it has to know that a summary really exists. Testing for `stop_reason == "compaction"` falls short, because the value is `"refusal"` whenever the summary was blocked. The dependable route in Python is to search `response.content` for the `compaction` block and then look at its `content`. A missing block or a `None` value means that the history stays as it is.

```python
found = next(
    (block for block in response.content if block.type == "compaction"), None
)
if found is not None and found.content is not None:
    ...  # rebuild the message list here
```